Every behavior change to the Anthropic SDK for Python needs a test that fails without the change and passes with it. Where the same logic lives in several places, fixing only one copy is a problem. And a hand-maintained list of fields, variants or names that also appears in generated code needs a tripwire test (one that catches an omission) if leaving out a member would cause a bug. Falling short on any of these is rated Important by REVIEW.md in the anthropics/anthropic-sdk-python repository.